A support engineer has just watched a team of agents solve an incident. He opens a fresh conversation, describes the same alerts and is surprised that the whole investigation starts over.

Anthropic's Ship Your First Managed Agent workshop sets up this moment deliberately at the end of Part 2. After the commander agent and its investigators have handled three on-call pages, the participant starts one more session and gives it the same three pages. The new session starts from zero and does all the work again.

The cause is that, before memory stores are added, sessions share nothing with each other. Part 3 of the workshop fixes this by having Claude Code create memory stores and mount them into the session.